Owen committed a markdown file describing his team's incident-report persona to `.claude/output-styles/` and named it in his agent's settings. He had earlier narrowed down which configuration levels the agent reads, and now has to confirm that the persona file is among them.

The file is an output style, a saved set of instructions that changes Claude's role, tone, and output format. The Claude Agent SDK loads output styles when the options include the user or project setting source. In TypeScript that is `settingSources: ['user']` or `settingSources: ['project']`. In Python it is `setting_sources=["user"]` or `setting_sources=["project"]`. Owen's file is project-level, whereas styles in `~/.claude/output-styles/` are user-level. His TypeScript options become:

```typescript
const options = {
  settingSources: ["project"],
  settings: { outputStyle: "Incident Report" }
};
```

`outputStyle` belongs inside `settings` because it is not a top-level `Options` field.